A novel-drafting assistant built on `claude-opus-5-6` stores each reply as a plain string: the code picks out the text block and saves only that in the history. The developer has just enabled server-side summarizing of long sessions and is checking whether this habit still works.

It does not. Compaction, the Claude API beta that summarizes earlier context once input tokens reach a trigger (default 150K), returns a `compaction` block that must be passed back on subsequent requests. Saving only the text drops that block. In the Python SDK, append the whole content list and extract text separately for display:

```python
messages.append({"role": "assistant", "content": response.content})
text = next(block.text for block in response.content if block.type == "text")
```

This applies on every model with compaction: Fable / Mythos 5, 5.1 and 5.2, Opus 4.6 and later, and Sonnet 4.6 and later.